"Nothing found in the way" is the message to aim for before retrying a design system that failed to move to Claude. Getting there means opening the design system in standalone Claude Design, clicking "Check," repairing the files that are listed, and repeating with "Check again." The design system then moves just as a project does. Both buttons belong to the card titled "Check whether this design system can move to Claude."